**`terraform plan -generate-config-out` for a Claude Tag import**

This command makes Terraform write a resource block with a Claude Tag channel's stored settings to `channel.tf`:

```bash
terraform plan -generate-config-out=channel.tf
```

Run it after you add an `import` block for the Slack channel, using the channel's `slch_` ID. Review the generated settings, then run `terraform apply`. You can delete the `import` block afterward. Claude Tag resources in Anthropic's Terraform provider call a beta API available to Claude Enterprise organizations only.